Describing role-based access to a connector takes two pieces of information: which of the organization's RBAC Roles is meant, and what that role grants for the connector in question. The beta organization connectors reference of the Claude API pairs those two pieces in a single object, covering one role at a time. That object's type name is `BetaConnectorRBACRole`.